A restricted runner pool is a Claude Tag environment that only some members may use and that an organization owner chooses in claude.ai. During a settings sync from version control, the Claude Tag API may refuse a Slack channel's environment with `runner_pool_restricted`. The sync should then resend the other settings and report the difference to an organization owner. Resending is needed because a request with one rejected setting stores none of them. The API is a beta for Claude Enterprise organizations only.